A company and a university lab can each use the drug target data that Claude retrieves from the Open Targets Platform, since it is available for commercial as well as academic purposes. Downstream users face no restriction on consuming it because of its public domain dedication, CC0 1.0. That marking applies to the data; Apache 2.0 is the license on the code of Claude's Open Targets connector.